**Q: Downstream code expects one plain string from Claude. Text Completions handed me that. What's the equivalent after porting to Messages in `anthropic` Python 1.x?**

Build the string from the text blocks of `message.content`. Text Completions, which 1.x of the `anthropic` Python SDK removes, put the reply in `completion.completion`. A Messages response holds content blocks instead, so you keep the blocks whose `type` is `"text"` and join their `text` values:

```python
message = client.messages.create(
    model="claude-opus-5-6",
    max_tokens=256,
    messages=[{"role": "user", "content": "Why is the sky blue?"}],
)
answer = "".join(b.text for b in message.content if b.type == "text")
```

Pass `answer` to the code that used to receive `completion.completion`.